**Q: I'm new to Claude Code plugins. How do I add the iMessage one, and will I have to redo it for every repo I work in?**

One install covers all your projects if you pick the right scope. Run `claude` in your terminal, then paste this at the Claude Code prompt rather than in your shell:

```
/plugin install imessage@claude-plugins-official
```

A panel opens. Choose **Install for you (user scope)** to have the plugin in all your projects. When `Plugin is now active.` appears, the install has finished.

This plugin is a channel, meaning an MCP server that pushes messages into your running session. Channels are in research preview, and the iMessage one requires macOS and Bun. Installing doesn't turn it on: you still exit and restart Claude Code with `claude --channels plugin:imessage@claude-plugins-official`.